`run_tools_eagerly=True`, set together with `stream=True` on the Python SDK's tool runner, allows a call to Claude's beta browser toolset to begin before the response ends. The tool runner is the SDK helper that runs the agentic loop. When streaming, it yields streams, each read with `stream.get_final_message()`. TypeScript uses `runToolsEagerly: true` with `stream: true`. In the snippet, `browser` is your toolset instance.

```python
runner = client.beta.messages.tool_runner(
    model="claude-opus-5-6",
    max_tokens=1024,
    tools=[browser],
    messages=[{"role": "user", "content": "Open example.com"}],
    stream=True,
    run_tools_eagerly=True,
)
for stream in runner:
    print(stream.get_final_message())
```